**We're still on Claude Sonnet 4.6 and Haiku 4.5. Do we have to upgrade to a newer Opus to get threshold compaction?**

No upgrade is required, as `claude-sonnet-4-6` and `claude-haiku-4-5-20251001` are both supported. Threshold compaction is the beta feature (header `compact-2026-01-12`) that has the Claude API summarize older context automatically at a token threshold. These are the supported model IDs by family:

- **Fable:** `claude-fable-5-2`, `claude-fable-5-1`, `claude-fable-5`
- **Mythos:** `claude-mythos-5-2`, `claude-mythos-5-1`, `claude-mythos-5`, `claude-mythos-preview`
- **Opus:** `claude-opus-5-6`, `claude-opus-5-5`, `claude-opus-5`, `claude-opus-4-8`, `claude-opus-4-7`, `claude-opus-4-6`
- **Sonnet:** `claude-sonnet-5-6`, `claude-sonnet-5-5`, `claude-sonnet-5`, `claude-sonnet-4-6`
- **Haiku:** `claude-haiku-5-5`, `claude-haiku-4-5-20251001`

On the Messages API you still need to opt in with a `compact_20260112` edit.